**Q: What's the response shape when I list a local session's messages in the Compliance API, and how do I know I've hit the last page?**

GET `/v1/compliance/apps/sessions/local/{local_session_id}/messages` returns three top-level fields:

- `data`: the messages, each of type `compliance_local_session_message` with a `role` of `user` or `assistant`.
- `next_page`: the pagination cursor, prefixed `page_`.
- `session`: the local session the messages belong to.

You're done when `next_page` is null, which means there is no further page. Until then, pass its value back as the `page` query parameter. Treat the cursor as an opaque string: don't parse or interpret it, because its format may change without notice.